**Q: My Claude Approvals rule has three overrides, each reading a different classifier. They seem to go one after another. Can they start together, and what's the trade-off?**

They can, and the trade-off is cost. An override swaps in another verdict for a rule when its `if` condition holds. In Claude Approvals (public beta, Team and Enterprise plans), the default is `run: sequential`, under which an override's classifiers normally wait for the overrides above it. That's the ordering you're seeing.

With `run: parallel`, the classifiers can all start at once. That can bill runs that no verdict needed, and each run that calls a model is charged to your organization's usage credits. To limit one run's time and spend in either setting, use `budget` in the classifier's `def.yml`.